Kwame organizes a weekly study group for programmers at a coworking space. He wants to cover one lesson per meeting and needs to know how many weeks to book and what to put on the calendar for each.

Anthropic's "Real world prompting" course, found in the anthropics/courses repository on GitHub, has five lessons. Its table of contents lists them in this order:

1. Prompting recap
2. Medical prompt walkthrough
3. Prompt engineering process
4. Call summarizing prompt walkthrough
5. Customer support bot prompt walkthrough

That gives Kwame five meetings. Three of them are walkthroughs of specific prompts: medical, call summarizing and customer support bot. He keeps the listed sequence, because Anthropic recommends starting at "Prompting recap" and says each lesson builds on key concepts taught in previous ones.